**One session per runner: sizing for Claude Code self-hosted environments**

One session per runner is the layout you get at `--capacity 1`, the concurrent-session cap that the hardening guidance for Claude Code self-hosted environments recommends, and with on-demand runners. In both cases each container receives one session's CPU and memory values, which start at 4 GiB of memory, a 2 CPU request and a 4 CPU limit. With on-demand runners you set them on the workload that your `spawn-runner` hook submits, such as a Kubernetes Job's pod template. Self-hosted environments are in public beta on Team and Enterprise plans.